A support engineering lead at a scheduling app company has a wall of unreadable error output and must write a ticket that another team can act on. Her draft is too vague to assign to anyone.

Anthropic's October 28, 2025 article "Fix software bugs faster with Claude" advises pasting cryptic error logs into Claude and asking for "probable root causes ranked by likelihood." She can do this in Claude.ai, the free web interface, where the article says analysis comes from Claude Sonnet 4.5.

According to the article, Claude identifies patterns in the error data and highlights the specific service, configuration change or code path that is responsible. The team then has a specific action item. The article's illustration is "check rate limiting in auth service" in place of "investigate API failures."